A team building an inventory forecasting dashboard uses Claude through a cloud platform rather than through the Claude API directly. A developer joining the project finds instructions that say to sign in at platform.claude.com and click **Create key**, and she asks whether she should follow them to get the dashboard's calls authenticated.

She shouldn't. Those Claude Console steps create a Developer API key, a secret that lets code call Claude, and they are for the Claude API. Developers who use Claude through a cloud platform follow that platform's authentication steps instead.

The deciding question is how the application reaches Claude. If it calls the Claude API and uses a key, that key is created on the Console's API keys page. Her dashboard goes through a cloud platform, so she sets up access the way that platform prescribes.